If Claude Code stops following a repository's `AGENTS.md` right after you create a file of personal, uncommitted instructions, the cause is likely that file: a `CLAUDE.local.md` in the working directory or above it makes Claude read `CLAUDE.md` files instead of `AGENTS.md` under the default setting. You don't have to delete it. Having both load is what the `claude-md-and-agents-md` value of the **Project instructions** setting does, and it's available in `/config` on v2.1.277 or later.